**A report that won't open on the phone**

On the train home, Aisha connects from her phone to the Claude Code session running on her office workstation, using Remote Control. She wants to check which of her skills go unused and types `/skill-doctor`, the command that reports each skill's context cost and usage. Claude Code answers:

```text
Skill usage reports are not available on this connection.
```

Nothing is broken. Over Remote Control, from a phone or a browser, Claude Code gives this reply in place of the report. Aisha has to run `/skill-doctor` in the terminal on the machine where the session is running, which here is the workstation.

Two more conditions apply once she is there. The command requires Claude Code v2.1.252 or later, and it isn't available in sessions that skip feature-flag fetching.